An integration with the Claude Compliance API loses access on the very next request after its key is removed, without any grace period. That immediate cutoff applies when deleting either a Console Admin API key or a Compliance Access Key. A key created long ago for a since-abandoned integration has not lapsed through age if it is a Compliance Access Key, because that key type has no automatic expiry.